Show notes for a podcast network are drafted by Claude through the TypeScript SDK, and the developer decides whether a draft is complete by checking that the last character is a period. The guess is unnecessary, because every Claude API Messages response carries a `stop_reason` field that states why the model stopped generating. It takes seven values:

- `end_turn`: Claude finished naturally.
- `max_tokens`: the output hit the request's `max_tokens` limit.
- `stop_sequence`: generation hit a custom stop sequence.
- `tool_use`: Claude wants to call a tool.
- `pause_turn`: the model paused and can be resumed.
- `refusal`: Claude refused for safety reasons.
- `schema_enforcement_failed`: the output never matched your schema.

The punctuation test can be replaced with a direct comparison on the result of `client.messages.create`:

```typescript
if (response.stop_reason !== "end_turn") {
  console.log(`Draft held for review: ${response.stop_reason}`);
}
```